Kwame is porting a Zoom stream client to another language and is unsure what text to sign, and with which key, when his client introduces itself to Zoom's servers.

The manual RTMS WebSocket example in the Zoom plugin for Claude (`anthropics/knowledge-work-plugins`) shows the handshake signature for RTMS, Zoom's meeting-data streaming protocol. It joins the client ID, an ID value and the stream ID with commas, computes an HMAC-SHA256 keyed with the client secret, and outputs hex:

```javascript
function generateSignature(clientId, idValue, streamId, clientSecret) {
  const message = `${clientId},${idValue},${streamId}`;
  return crypto.createHmac('sha256', clientSecret)
    .update(message)
    .digest('hex');
}
```

The ID value depends on the product: `meeting_uuid` for meetings and webinars, `session_id` for Video SDK. Kwame needs only one signing function, because the signaling handshake and the media handshake both use this method.